A car-rental company's chat handles two very different jobs: extending a booking by a day, and planning a multi-city itinerary with several vehicles. The developer wants a quick model for simple work and a stronger one for complex work, and sketches a dispatcher that picks a model afresh for every message.

Half of the idea fits Claude Platform well. Different kinds of traffic can run different Claude models, so extension chats can use one and itinerary chats another. The choice should be made when a conversation starts and kept for its whole length.

Picking per message is the part to drop. Switching models inside a conversation starts the prompt cache over, so the history that was cached becomes uncached input again, and uncached input adds to time to first token. When needs shift mid-chat, the developer changes effort instead.